**Version requirement for `claude purge`**

`claude purge`, the command that deletes most of a developer's local Claude Code session data, requires Claude Code v2.1.288 or later. Computers running v2.1.126 through v2.1.287 use `claude project purge --all --yes` in its place. In both cases the purge is the second command, run after `claude daemon stop --any` has stopped background sessions.

```bash
# v2.1.288 or later
claude purge --all --yes

# v2.1.126 through v2.1.287
claude project purge --all --yes
```